**Q: So I've got images full of trade data, and I'm wondering whether anyone has a worked example of pulling the numbers out as real numbers with Anthropic's models and LlamaIndex?**

The Claude Cookbook has one in its LlamaIndex multi-modal notebook, written in Python and published March 8, 2024. It loads a sample image, `ark_email_sample.png`, and runs it through `MultiModalLLMCompletionProgram` (LlamaIndex's image-to-Pydantic program) with an `AnthropicMultiModal` LLM. The prompt asked for the stock information in the image, limited to just one fund. The result was the fund ARKK with a Buy of TSLA, company TESLA INC. The numeric fields came back typed according to the Pydantic schema: `shares_traded` as the integer 93664 and `percent_of_total_etf` as the float 0.2453.